"Where does Anthropic put the notes?" asks a developer building a choir's sheet-music assistant. She enabled saved notes, ran one request, and went looking for a result that doesn't exist.

The Claude API's memory tool is client-side, so the storage and the work belong to her application. With `{"type": "memory_20250818", "name": "memory"}` in `tools`, the reply from `claude-opus-5-6` ends in a `tool_use` block, which only asks for an operation:

```json
{
  "type": "tool_use",
  "id": "toolu_01C4D5E6F7G8H9I0J1K2L3M4",
  "name": "memory",
  "input": {
    "command": "view",
    "path": "/memories"
  }
}
```

Nothing has been listed yet. Her code lists the directory, puts the text in the `content` of a `tool_result` block whose `tool_use_id` matches that `id`, and sends the conversation back so Claude can continue. This is the standard tool-use loop.